**Telling repositories and environments apart in cloud sessions**

With more than one repository in a cloud session, a user can see which one is displayed and move to another from the Changes pane, and a comment on a diff will usually, though not always, let Claude know which repository is meant. Admins choosing from the Default environment list find entries sorted under two headings, Anthropic-hosted and Self-hosted. These improvements reached Claude Code on the web in version 2.1.334.